**Do I need to tell Claude to cite its sources?**

No special prompting is needed in the Claude Messages API. Ask the question normally, and a supported model such as `claude-opus-5` attaches citations to the text that draws on your content, whether a custom tool returned that content or you placed it in the user message yourself. If citations are missing, check two things. A request for JSON-only output can reduce or remove them, and they stay disabled until you opt in. The opt-in is `citations.enabled` set to `true` on the `search_result` blocks, with the same value on all of them in a request.